# Pairing notes: a teammate's first `at capacity` result on an MCP tunnel

Tomás is switching a Docker Compose host to a new connect token for a Claude Enterprise MCP tunnel, with Wen watching. The switch briefly runs a second tunnel client, which reads the new token from `data/connect-token` at startup.

**Tomás:** The check printed `at capacity` instead of `relay authenticated`. Did I take the tunnel down?

**Wen:** No. The old tunnel client is only removed when the new one has authenticated, so it's still serving. Its weak spot is a restart, because then it reads whichever token is stored in `data/connect-token`.

**Tomás:** I'll open another terminal and clean up.

**Wen:** Stay in this one. This line ran here, so this is the shell where `$NEW` holds the second client's container ID:

```bash
NEW=$(docker compose ps -aq tunnel-client | grep -v "$OLD")
```

**Tomás:** What do I run?

**Wen:** `docker logs "$NEW"` for the cause, followed by `docker rm -f "$NEW"`.

**Tomás:** It's gone. What about the capacity message?

**Wen:** The switch needs the tunnel to be below its tunnel client limit, since two clients run for a short time. Follow the guidance titled "The tunnel is at capacity". Before that, decide whether you can fix this right now. If you can't, store the old token in `data/connect-token` again.

**Tomás:** I can't until this afternoon, so I'll restore it. Later, do I just scale to two clients again?

**Wen:** Go back further. Once the cause is corrected, repeat the switch from step one, **Store the new token**. Then start the second client and run the check again.